Section 10.1.1 of the NIH/FDA clinical protocol template in the anthropics/healthcare clinical-trial-protocol skill sets the standards for obtaining and documenting informed consent. The investigator must comply with applicable regulatory requirements, for which the template gives 45 CFR Part 46, 21 CFR Part 50 and 21 CFR Part 56 as examples. The investigator should also adhere to ICH GCP, the Good Clinical Practice guidance of the International Conference on Harmonisation.